An online coding school has already set up one reviewer agent and one cloud environment on Claude Managed Agents. Each student submission should now become its own run, with a readable label and the student's code attached.

Each run is a session. The TypeScript SDK creates one with `client.beta.sessions.create` (beta namespace), pointing at an agent that already exists. The `agent` field carries that agent's ID and version, `environment_id` selects the environment, `title` names the session, and `resources` attaches inputs such as a repository.

```typescript
const session = await client.beta.sessions.create({
  agent: { type: "agent", id: agent.id, version: agent.version },
  environment_id: environment.id,
  async_tools: { type: "enabled" },
  title: "Code review session",
  resources: [{
    type: "github_repository",
    url: "https://github.com/owner/repo",
    mount_path: "/workspace/repo",
    authorization_token: process.env.GITHUB_TOKEN,
    checkout: { type: "branch", name: "main" },
  }],
});
```

Here `agent` and `environment` are the results of earlier create calls. The school reuses them and does not call `agents.create` per submission.